The held-away alts check, a lightweight read of alternative investment platforms in the `/pre-meeting` skill of Anthropic's Claude for Financial Advisors plugin, is optional, and its absence isn't a gap. No platform gets read in the check when none is connected, or when the only one connected is a platform whose holdings the prep doc already reads. In either case the skill tells Claude to omit the line entirely, add no "pending" marker, and write no sentence saying that no platform is connected.